`Edit(path)` is the form of Claude Agent SDK permission rule that covers every built-in tool that writes files, `Write` and `NotebookEdit` included. Scoped rules, which apply to matching calls rather than to a whole tool, accept a path pattern for `Read` and `Edit`. Naming another writing tool in a path rule doesn't work: `Write(path)` and `NotebookEdit(path)` match no call, so they have no effect. A path rule meant for any file-writing tool is always written with `Edit`.